**Q: One of our roles shows `capability_access_all`. So that role has literally everything, models included, right?**

Not quite. In the Claude API's RBAC Roles API, which is available to Claude Enterprise organizations only, `capability_access_all` is a blanket capability-access mode that appears as the `action` of a permission on an `organization` resource. It grants every product-feature entitlement (`chat` is an example of one), with one exception: `inference_hooks_inspection`. A role holds `inference_hooks_inspection` only through its own permission row.

The mode also does not grant model-access entitlements. To tell whether the role holds `inference_hooks_inspection`, list its permissions with `GET /v1/organizations/rbac_roles/{rbac_role_id}/permissions` and look for a separate row for that entitlement. The blanket row never implies it.